When members use connectors with Chat and Cowork unified (Cowork's features inside claude.ai chat) switched on, the Claude Enterprise analytics API splits that activity two ways: chat conversations and Cowork sessions. An administrator calling Get Connector Usage at `GET /v1/organizations/analytics/connectors` with a `read:analytics` key finds conversation usage under `chat` and Cowork session usage under `sessions`, both nested in `chat_cowork_unified_metrics`. Neither part covers activity from times when the unified experience was off, and the parent object is left out wherever the feature is unavailable.